**Q: How do I tell in advance whether a language model will know a topic well? It's solid on mainstream questions and shaky on my obscure specialty.**

That pattern is what the Knowledge section of Claude Academy's "AI capabilities and limitations" course predicts. According to the course, a model knows what appeared in its training data frequently, recently and consistently. It is therefore strong on mainstream topics and popular languages, and weaker on anything rare, recent, niche or contested. Before asking, judge where your question sits on that spectrum. A mainstream question sits toward the end where you can trust the answer. A question from your obscure specialty sits toward the weak end, which is when to bring your own sources.